Enterprise-managed authorization in Claude lets an admin authorize a Model Context Protocol (MCP) connector once. Users then inherit access through the groups and roles that they already have in the organization's identity provider (IdP), and the connector is there the first time someone opens Claude. Anthropic describes the result as "zero-touch connector setup for the end user."